Listing, creating, retrieving and deleting Claude Managed Agents sessions is split across two route files in Anthropic's Deal Desk workshop solution (repository anthropics/cwc-workshops). To fetch or remove a session, the app calls `sessions.retrieve` and `sessions.delete` from `app/api/session/[id]/route.ts`. To show existing sessions with `sessions.list`, or to start a new one with `sessions.create` using an agent, environment, resources and vault, it relies on `app/api/sessions/route.ts`.